"My own code fetches nothing, so why add a policy tag?" asks a developer who is evaluating a travel-postcard writer. His custom results page embeds model output, and he cannot predict what that output will reference.

The embedded material is the reason. In Claude's eval and hillclimb workflow (graded test cases, with variants tried in rounds), a page written by hand alongside `report.html` carries a `Content-Security-Policy` meta tag so that content embedded in the page cannot load anything from the network either. Keeping his own script free of CDN scripts, fonts and images covers only the part he wrote. The tag reads:

```html
<meta http-equiv="Content-Security-Policy" content="default-src 'none'; script-src 'unsafe-inline'; style-src 'unsafe-inline'; img-src data:">
```

Because `img-src` lists only `data:`, any picture he wants on the page, such as a postcard the grade depends on, is inlined as a `data:` URI.